A car-wash chain runs two small apps on Claude: a membership chatbot on Amazon Bedrock and a newer review-reply tool on Claude Platform on AWS. The developer who maintains both has been treating them as one AWS service sold under two names, and wants to merge their entries in the service inventory.

The entries should stay separate, because different companies run the inference stack, meaning the systems that execute the model. For the review-reply tool, Anthropic operates Claude Platform on AWS and is the inference data processor. For the chatbot, AWS is both the operator and the inference data processor, and that holds for either Bedrock offering, `bedrock-mantle` or `bedrock-runtime`.

| App | Offering | Operator | Inference data processor |
| --- | --- | --- | --- |
| Review replies | Claude Platform on AWS | Anthropic | Anthropic |
| Membership chatbot | Amazon Bedrock | AWS | AWS |